**With SDK auto-resume on, what do I still have to do?**

*If I add the auto-resume helper, like Python's `BetaAutoResumeMiddleware`, do I still set the header, merge responses and dedupe the stream?*

The Anthropic SDK covers those jobs for requests made through its beta messages interface. It enables Resumable Messages (the beta that continues a paused turn with a resumption token), sends the `resumption-2026-10-08` header, and hands you the output of all the requests as a single response. The stream doesn't repeat what was produced before a pause.

Call through `client.beta.messages`, which is spelled `client.Beta.Messages` in C# and Go, `client.beta().messages()` in Java and Rust, and `$client->beta->messages` in PHP. You should still check whether the returned response is finished.